Malwarebytes, a plugin in the Claude marketplace, returns three kinds of information according to its listing: instant scam verdicts, domain ownership details and risk levels. The listing names unknown callers, shortened URLs and suspicious messages as the things it assesses, and it places the check at a particular moment, before the user clicks, calls or replies.